**Making Claude continue from a partial reply (2024 documentation)**

To have Claude pick up from text already written for it, a developer had two routes, depending on the API. Giving the final message the assistant role caused the Messages API to continue that response. Placing part of the response in the prompt itself did the equivalent job in the Text Completions API. The technique is called mid-response prompting. This description applies to older models and comes from the Claude documentation behind the July 2, 2024 Claude Cookbook guide on retrieval augmented generation.